Suppose your team refreshes its key material on a calendar that it sets, and one of those keys protects Claude data. You can keep that calendar, do the work entirely in your key management service, and change nothing on the Claude side. For a customer-managed encryption key (CMEK), this is rotation within the same key, which differs from moving to another key. After each rotation, leave the previous key versions enabled.